**Keeping a call ledger**

A client for a Claude Managed Agents (beta) session with async tools can have several tool calls open while the agent continues its work. A small ledger, with one row per call in storage that outlives the client process, covers most of the rules for handling them.

| Moment | Ledger write | Reason |
| --- | --- | --- |
| Before starting the tool | The call's ID | Marks the call as taken |
| Before sending the result | The result | Lets the result be sent again |

*The ID prevents duplicate runs.* Work starts from the call's own event, such as `agent.custom_tool_use`. It doesn't start from `session.status_idle` or a webhook, which might never arrive while other work keeps the session `running`. An idle event that does show up can list a call whose row already exists, and that call isn't run again.

*The stored result makes retries simple.* A call waits until it receives a result. If the request carrying `user.custom_tool_result` meets a network error, a 429 or a 5xx status, the client resends the stored value. Should the first attempt have landed after all, the duplicate has no effect on the call.

*Both entries survive a lost stream.* Streams drop, and the server can end one without an error after several eventless minutes, even though work remains. After reconnecting, the ledger shows which calls were started and which results exist.

Rows don't need to be answered in sequence. Answers are accepted in any order, including while the session is `running`. One dependency sits inside a row: a custom tool call that needs confirmation must get `user.tool_confirmation` first, and a result sent ahead of it returns a 400 error.